**Q: I'm new to Zoom integrations and there seem to be several ways to log an app in. How do I tell which one suits what I'm building?**

Start from the kind of app. The OAuth flows guide in the Zoom plugin, which lives in Anthropic's knowledge-work-plugins repository, pairs each of Zoom's four OAuth flows with one use case:

- Server-to-Server (S2S) OAuth is for backend automation.
- User OAuth is for SaaS apps.
- Device Flow is for TV and kiosk apps.
- The Chatbot flow is for chat bots.

The guide's decision matrix sharpens these a little. S2S OAuth covers automation on your own Zoom account, User OAuth covers a SaaS app for other Zoom users, Device Flow covers a device without a browser, and the Chatbot flow is for a Team Chat bot only.